# Migration note: from a one-workspace key to an organization-scoped key in Python

A reporting service has been calling the Claude API with a Developer API key scoped to one workspace. It now needs several workspaces, so the team is switching to a key scoped to the organization. One thing changes in the requests: the `anthropic-workspace-id` header, which names the workspace to use.

| | Scoped to one workspace | Scoped to the organization |
| --- | --- | --- |
| Header on Claude API requests | Optional | Required on every request |
| If sent | Must name the key's own workspace | Names the workspace to use |

Deploying the new key without the header produces a 400 `invalid_request_error` stating that the key is not scoped to a workspace. Adding the header fixes it, and so does going back to a workspace-scoped key.

**Collect the IDs.** The **ID** column on the Workspaces page of the Claude Console (`platform.claude.com/settings/workspaces`) shows them, default workspace included. The Admin API's List Workspaces endpoint returns them too, but leaves out the default workspace unless you pass `include_default=true`.

**Set the header.** The Claude Python SDK accepts it per call or per client:

```python
client = Anthropic()
message = client.messages.create(
    model="claude-opus-5-6",
    max_tokens=1024,
    messages=[{"role": "user", "content": "Hello, Claude"}],
    extra_headers={"anthropic-workspace-id": "wrkspc_01AbCdEfGhJkLmNpQrStUvWx"},
)

workspace_client = Anthropic(
    default_headers={"anthropic-workspace-id": "wrkspc_01AbCdEfGhJkLmNpQrStUvWx"},
)
```

**Keep it off administrative calls.** Admin API requests refuse `anthropic-workspace-id`, so any code that calls the Admin API must omit the header.